A homework-help service already records traces for its database calls and web handlers, yet the code that calls Claude through an SDK has no tracing configured. The developer wants a task list for the sprint and needs to know what pieces are involved.

The fit is Claude Platform's OpenTelemetry SDK tracing. Setup involves an install command, which is specific to the programming language, so he should take the one for the language his service uses. It also involves setting up a tracer provider, the OpenTelemetry component that produces traces. SDK tracing has both SDK options and environment variables, and both belong on his list to review.

The install commands, tracer provider setup, options and variables are given at `https://platform.claude.com/docs/en/manage-claude/opentelemetry/sdk.md`.